**Q: I remember reading that a couple of Claude customers spent some of their Anthropic commitment on Snowflake. Was that Power Digital and ThoughtSpot?**

Yes, those are the two. Anthropic's customer spotlight of September 23, 2026 reported that Power Digital and ThoughtSpot used the Claude Marketplace to put part of their Anthropic commitments toward Snowflake, where their data lives. The Claude Marketplace lets customers use a portion of their committed Anthropic spend on Claude-powered software, and Snowflake is among the companies that Anthropic named as offering it. The same spotlight also featured CodeRabbit, which directed part of its commitment to Vercel, where its coding agents run.